**Ties advance along with the leaders**

If two Claude API setups can't be told apart on seconds after the whole eval has run, and one of them is a leader, both continue to the next stage. There can be two leaders: the top performer inside the per-task cost limit and, when it differs, the top performer that costs no more than the workload does today. Only setups that got through the quick screening pass reach the whole eval. A measured latency search refers to this group as the configurations carried forward.